Pub quiz hosts generate questions from reference pages, and they have two complaints about the app: disputed answers come with no pointer to the page, and enormous pages run up token use. The developer was about to trim text and track quotes manually.

The web fetch tool in the Claude Messages API has an optional parameter for each problem:

```json
{
  "type": "web_fetch_20250910",
  "name": "web_fetch",
  "citations": {"enabled": true},
  "max_content_tokens": 100000
}
```

`citations` enables citations for the fetched content. `max_content_tokens` sets the maximum content length in tokens, with 100000 serving only as an example value, and longer content is truncated. The limit is approximate and covers text, leaving binary content such as PDFs unaffected. In Claude Managed Agents, the `web_fetch` toolset entry accepts `max_content_tokens` but comes without `citations`.